An existing tool called `computer` can't stay in a Claude Messages API request's `tools` array once `computer_toolset_20260801` is added, because the combination returns an `invalid_request_error`. A tool called `browser` conflicts with `browser_toolset_20260801` in the same way, and listing either toolset twice fails with that error too. The permitted combination is one entry for the computer use toolset next to one entry for the browser use toolset.